A real estate startup sends large property photos to Claude, and one request fails because a picture is too big. The developer wants to resize it correctly rather than guess at the allowed size.

The Claude Messages API describes this failure with the `ImageDimensionsTooLargeErrorDetails` object. Its `error_code` is `"image_dimensions_too_large"`, and its `max_side_length_pixels` field is a number giving the limit the images exceeded: the largest width or height, in pixels, that an image on this request may have. Because the figure applies to either side, the developer needs both the width and the height of each photo to be no larger than `max_side_length_pixels`. The value is stated for that request, so his resize code can read it from the error details.